Whether individual transaction amounts add up to their rollup total is one thing Claude is told to verify by the TRES Finance plugin for Claude Code. The same checklist asks which single rollup has the most individual transactions behind it, what dates the underlying transactions span, and how the number of original transactions compares with the number of rollup parents. The tres-report-analyzer skill's playbook prescribes these steps for the TRES report named Rollup Breakdown, whose type identifier is `ROLLUP_BREAKDOWN`.